Five dollars buys a million input tokens and twenty-five dollars buys a million output tokens, which makes generated text five times as expensive per token as the text sent in. Those were the rates for Claude Opus 4.7, and Anthropic kept them when it released Claude Opus 4.8. The changelog entry for the newer model lists its pricing as unchanged at $5 and $25 per million tokens.